**Couldn’t validate that repository** is one error shared by three checks in the Claude plugin directory's developer portal: the file-name check, the plugin-path check, and the `.gitattributes` check. It appears in the submission form when validation stops before producing a report, so no findings come with it. The message doesn't say which cause applies, which means the developer has to go through each of the three.